Once the Claude API has returned its response, the prompt and Claude's reply are normally not kept. Retention past that point happens only if the model in use carries data retention requirements of its own, or if legal compliance or combating misuse calls for it. These terms describe message content in requests that use strict tool use, meaning requests whose tool definitions set `strict: true` to enforce their `input_schema`.